**Fields in the Create Federation Issuer 200 response**

Create Federation Issuer (`POST /v1/organizations/federation_issuers`, Claude API) registers an OIDC issuer for workload identity federation and returns 15 top-level fields with HTTP 200. `id`, `type` and `name` identify the issuer. `issuer_url`, `jwks`, `check_jti` and `max_jwt_lifetime_seconds` hold its configuration. `jwks_polling_disabled_at` and `poll_status` describe Anthropic's polling of its signing keys. The history of the record is in `created_at`, `created_by_actor_id`, `updated_at`, `updated_by_actor_id`, `archived_at` and `archived_by_actor_id`.